**Someone told me Claude's refusals and fallback feature is "still beta on the cloud providers." We deploy on Google Cloud and through bedrock-runtime. True?**

That mixes up two things. Refusals and fallback are listed as stable on all of these platforms:

- Claude API
- Amazon Bedrock
- Amazon Bedrock (bedrock-runtime)
- Claude Platform on AWS
- Claude Models on Google Cloud (Anthropic managed)
- Claude Models on Google Cloud (Google managed)
- Microsoft Foundry

Both of your deployments appear there, whichever Google Cloud variant you run. The beta label belongs to two specific ways of retrying a refused request on another model: server-side fallback, where the API retries inside one request, and client-side fallback, a single setting on the SDK client.